**My understanding is that the k12-teacher-skills CLA is a license and that I keep ownership of what I write. Is that correct?**

Yes, that reading is correct. Under the Individual Contributor License Agreement (CLA) v2.2 for Anthropic's k12-teacher-skills project, you "reserve all right, title, and interest in and to Your Contributions." There is one exception: the license that the agreement grants. That license goes to two groups, namely Anthropic, PBC and the recipients of software that Anthropic distributes. Apart from what you license to them under the agreement, the rights in your Contributions stay with you.